**Why does the Cookbook's search harness use a 3M task budget when the demo questions are DeepSearchQA-style? I never see a compaction block.**

The Claude Cookbook's agentic search harness, a Python loop on the Messages API running `claude-sonnet-5-5`, borrows the BrowseComp configuration on purpose. A 3M budget makes server-side compaction meaningful, so the feature that summarizes long histories has a real role:

```python
OUTPUT_CONFIG = {
    "effort": "max",
    "task_budget": {"type": "tokens", "total": 3_000_000},
}
```

Seeing no compaction on DeepSearchQA-type questions isn't a sign of a bug. Most DeepSearchQA questions finish well under 1M tokens and never trigger it. Both features are betas, enabled with `compact-2026-01-12` and `task-budgets-2026-03-13` in the request's `betas` list.